In the Claude for Manufacturing plugin, the Microsoft 365 connector, used for documents, mail and the export folder, is read-only by default. Because of that, the plugin's README explains, outputs come back to the user as files and pages, and the user places them where they belong. There is one exception: the plugin's two dashboards live privately in the user's own Claude artifact store.